**Why text written before a tool call can go missing**

An application on the Claude Messages API may read every `text` block in a response and still miss something that Claude wrote just ahead of a tool call. Some models can return such text inside a `thinking` block, and that block has no content while `thinking.display` is at its default. Applications that use async tools, where a slow call is answered right away and its result is sent later, meet this behavior too: calling the `wait` tool counts as a tool call, so text that precedes it is affected in the same way.